An agency developer bills each client project to a separate API key, which she attaches as an option on individual calls. A reply stops partway, she continues it with an empty call, and she assumes the project's key comes along.

On a message thread (beta) in the Anthropic Go SDK, that assumption is wrong. A resume, meaning a `Send` with no messages under the `resumption-2026-10-08` beta with `Resumption` enabled, reuses the params of the call that stopped. It does not reuse request options, and it does not reuse `FallbackCreditToken`. She has to pass `option.WithAPIKey` again on the call that resumes, along with any other request option she still needs.